The first file has just shown up in a freight company's S3 bucket, and the developer of its dispatch assistant wants to switch drivers over to the new workspace immediately. That would be too early.

After you turn on Enterprise Frontier Safeguards (EFS, in beta) for a Claude Platform on AWS workspace, wait 10 minutes after the first new object appears under `slab/` or `safeguards-data/slab/` before sending real traffic. The clock starts when that object arrives in the bucket selected under **Sealed Safety Data storage**, which receives encrypted prompts, responses, and model reasoning.

Until the bucket selection takes effect, this data might go to Anthropic-managed storage, even from a new workspace. The developer notes when the first object arrived, sends only test requests with no sensitive data for the next 10 minutes, and moves the dispatch traffic afterward.